**Q: I'm new to building agents, and it bugs me that mine could repeat the same error run after run. Does Claude Managed Agents have anything that helps an agent get better between runs?**

It has a feature called dreaming, which Anthropic introduced for Claude Managed Agents at Code w/ Claude SF 2026. Dreaming is a scheduled process that reviews past agent sessions, surfaces patterns in them, and curates memory so that agents improve between runs. Repeated errors are one of the things it is meant to pick up: recurring mistakes, shared workflows, and team preferences get pulled into a more useful memory store. Anthropic's May 12, 2026 recap listed dreaming as available to all developers.